# Troubleshooting the Vertex AI client in the Anthropic C# SDK

These entries cover Anthropic.Vertex, the Anthropic C# SDK package for reaching Claude through Vertex AI. Check the installed package version first, since each symptom is tied to a release.

## A `UserProfiles` request throws `NotSupportedException`

**Cause:** `AnthropicVertexClient`, the client class for Vertex AI, has no support for `UserProfiles` requests. The exception was introduced deliberately in version 0.7.0 on 2026-10-20.

**Fix:** Stop sending `UserProfiles` requests through `AnthropicVertexClient`.

## Request bodies look different after an upgrade

**Symptom:** A test that compares serialized request text fails. It expected the first string below and received the second:

```
"a \u002B b \u003C c"
"a + b < c"
```

**Cause:** Version 1.0.6, released 2026-12-09, made the client allocate less memory for large image and PDF requests. With that release, request bodies stopped escaping `+`, `<`, `>`, `&`, `'`, backticks and most non-ASCII text as `\uXXXX`. Some non-ASCII text can still be escaped, because the change covered most of it and not all.

**Fix:** The JSON means the same as before. Update the expected text, or have the test compare parsed JSON values.

## Token counting does not work on the Vertex AI client

**Cause:** The package may be too old. Support for token counting, which reports how many tokens a request contains, reached the Vertex AI client in version 1.1.0, released 2026-12-18.

**Fix:** Upgrade Anthropic.Vertex to 1.1.0 or later. That upgrade also includes the 1.0.6 escaping change described above.